**Q: We have several people on the deal team splitting up verification of a document review. My sense is that Google Sheets suits that better than an Excel file for the tabular-review skill. True?**

True, according to the Google Sheets output spec of the tabular-review skill in Anthropic's corporate-legal plugin. The spec says Sheets handles concurrent review better than a local `.xlsx`, and calls it the format to use when a deal team wants to divide verification work.

It names a second advantage over Excel. When the reviewed documents are in Google Drive, which is common for VDR (virtual data room) exports and internal repositories, each row's document name should be a hyperlink to the file. Sheets supports this click-to-source pattern natively.